YAML frontmatter is the block in an Agent Skill that gives Claude discovery information. It is enclosed between two `---` lines and carries the fields `name` and `description`. This example belongs to a Skill named `pdf-processing`, whose description lists its PDF tasks and then the circumstances in which to use it:

```yaml
---
name: pdf-processing
description: Extract text and tables from PDF files, fill forms, merge documents. Use when working with PDF files or when the user mentions PDFs, forms, or document extraction.
---
```